A scholarship finder marks a student's search as done whenever Claude's response has no `tool_use` stop reason. For wide-ranging searches, students sometimes get a result that stops partway, stamped "complete."

The check is too loose for an app that uses server tools such as `web_search` on the Claude API. Those tools run in a server-side loop inside Anthropic's infrastructure, and the loop has an iteration cap. When the model is still iterating as it hits the cap, the response carries `stop_reason: "pause_turn"` in place of `"end_turn"`. A paused turn means the work isn't complete, so it should not be shown or stored as a final answer. The app needs a separate branch for `"pause_turn"` that re-sends the conversation, paused response included, so the model can continue where it left off.